**Q: Sorting our customers into rollout groups for Enterprise Frontier Safeguards on Claude Platform. A few have workspaces marked Legacy zero data retention. Can those go in the "enable in the existing workspace" group?**

No, put them in a migration group. Enterprise Frontier Safeguards (EFS) can't be turned on in a linked workspace (a workspace tied to one customer's user profile) that is on Legacy zero data retention, also called Legacy ZDR.

For each of those customers, create a new linked workspace and move their traffic to it. If the customer uses a key, send nothing through the new workspace, including test requests, until that key is attached.

Linked workspaces that aren't on Legacy ZDR belong in your other group, where EFS is turned on through the Admin API.